An owner can act on a risk only when the entry says which record is involved and what to do about it. "USD 3,400 from Acme Corp, 47 days overdue, no response since Mar 12" passes that test, because amount, customer, lateness and last contact are all present, whereas "some overdue invoices" gives nothing to work with. Requiring a named record plus a next step on each risk is a rule of business-pulse, the one-page snapshot skill in Anthropic's small-business plugin (repository anthropics/knowledge-work-plugins).